With thinking turned off on Claude Sonnet 5.5, a Claude API request must keep effort at `high` or lower, must not change effort per message, and must not add `block_binding`, `display` or `budget_tokens` next to the thinking type. These rules belong to `between_tools`, and each violation is a 400. Using `xhigh` or `max` requires enabling thinking. Models other than Claude Sonnet 5.5 respond with `"thinking.type.between_tools" is not supported for this model.`

Rejected because of the effort level:

```json
{
  "model": "claude-sonnet-5-5",
  "thinking": {"type": "between_tools"},
  "output_config": {"effort": "max"}
}
```